Data scientists at an energy company already reach AWS through the company's single sign-on portal, and their administrator wants the Claude app's Bedrock connection to use that same login.

Claude Desktop on 3P (third-party) configures AWS SSO (single sign-on) for Bedrock with four managed-configuration keys in the Connection category. The portal address goes in `inferenceBedrockSsoStartUrl` (AWS SSO start URL). The SSO region goes in `inferenceBedrockSsoRegion` (AWS SSO region), a separate key from `inferenceBedrockRegion` (AWS region). The account goes in `inferenceBedrockSsoAccountId` (AWS SSO account ID), and the role goes in `inferenceBedrockSsoRoleName` (AWS SSO role name).

All four SSO keys also work with the Admin Console. Unless a label in a key's entry says otherwise, he can set them in an MDM (mobile device management) profile or the local configuration file, or return them from a bootstrap server.